`between_tools` is the thinking setting that runs Claude Sonnet 5.5 without up-front thinking, sent as follows:

```json
"thinking": {"type": "between_tools"}
```

It is accepted at `high` effort or below. The `xhigh` and `max` effort levels reject it with a 400 error, so up-front thinking cannot be switched off there. Those two levels also make thinking and replies much longer, which is why they should be kept for work where a quality gain has been measured.